Three hours into a long refactoring conversation in Claude Code, Rafael decides to try a different model for one tricky function. He assumes the change is as light as flipping a toggle.

It has a consequence. After a model switch in the middle of a conversation, the next response re-reads the full history uncached, meaning without the benefit of the prompt cache. The longer the conversation, the more history there is to read again.

Claude Code 2.1.108 (April 14, 2026) improved the `/model` command to warn about this before switching models mid-conversation. On that version, when Rafael ran `/model` and chose another model, the warning came before the switch took place. He could then weigh three hours of history being re-read uncached against the benefit of trying the other model on that function.